**`principal_ids[]` query parameter (List API Keys, Claude API)**

`principal_ids[]` is an optional query parameter of List API Keys (`GET /v1/organizations/api_keys`) in the Claude API. It takes an array of strings, each the ID of a user or service account, and filters the list by the identity that an API key acts as. An empty value has its own meaning: it matches the API keys that act as neither a user nor a service account.